An admin planning a rollout of Enterprise Frontier Safeguards (EFS) may want to know which work is one-time. When the company provides Claude to customers of its own, organization setup happens a single time, and its scope is the terms, the bucket, and the workspaces. Keep in mind that EFS is a beta, and that a company whose customer traffic runs on a platform other than Claude Platform should begin with "EFS availability". The page that walks through this one-time work is titled "Set up your organization".